**Pre-send checklist for custom tool results in Managed Agents (Java SDK)**

A custom tool call reaches a Java client as an `agent.custom_tool_use` event in a Managed Agents session. The client runs the tool and reports the outcome through `client.beta().sessions().events()`. Work through these items in order for each call.

1. **Locate the call.** A client that does not hold a stream open can poll the session's events. The auto-pager walks the list, and `type()` identifies each event.

```java
for (var event : client.beta().sessions().events().list(session.id()).autoPager()) {
    System.out.println(event.type() + ": " + event);
}
```

2. **Read `evaluated_permission` before running anything.** This field on the event governs the next step.
3. **Stop on `deny`.** A denied call is never executed, and it gets no answer either.
4. **Confirm on `ask`.** The confirmation comes before the tool runs, not after.
5. **Copy the right id.** The value passed to `customToolUseId` is the id of the `agent.custom_tool_use` event itself, for example `sevt_abc123`. The session id is a separate argument to `send`.
6. **Send the result.** Build a `BetaManagedAgentsUserCustomToolResultEventParams`, attach the output with `addTextContent`, and add it to an `EventSendParams`.

```java
import com.anthropic.models.beta.sessions.events.BetaManagedAgentsUserCustomToolResultEventParams;
import com.anthropic.models.beta.sessions.events.EventSendParams;

client.beta().sessions().events().send(session.id(), EventSendParams.builder()
    .addEvent(BetaManagedAgentsUserCustomToolResultEventParams.builder()
        .customToolUseId("sevt_abc123")
        .addTextContent("All 42 tests passed.")
        .build())
    .build());
```

Both imported classes belong to the package `com.anthropic.models.beta.sessions.events`.